`MEETING_STATUS_CONNECTING` is the meeting status at which a Zoom Meeting SDK app on Windows should create its Custom UI, according to the Zoom plugin's example in anthropics/knowledge-work-plugins. The example says not to wait for IN_MEETING, because the SDK needs the video container ready before it starts rendering. When `onMeetingStatusChanged` reports CONNECTING, the example creates its window, the Custom UI manager and the video container.

```cpp
SDKError err = CreateCustomizedUIMgr(&pCustomUIMgr);
err = pCustomUIMgr->CreateVideoContainer(&pVideoContainer, hMyWindow, rc);
```